"Is this only for online shops?" asks Devon, who handles outreach at an animal rescue charity. He needs a monthly update for supporters and a greeting for people who have just signed up.

According to its listing in the Claude marketplace, the Email Design & Copy - Automations.app plugin is not limited to retail. The listing says it is built for creators, agencies, nonprofits and teams in any industry, so a charity is among the audiences it names directly. The email types it lists also match Devon's work: newsletters, launches, promotions, welcome emails and more. His monthly update is a newsletter, and his greeting for new sign-ups is a welcome email. He would start from the charity's website URL, with a brand kit if it has one.